`client.beta.messages.tool_runner` in the Anthropic Python SDK runs a browser agent when given a provider's driver, the object that operates the browser for the beta browser toolset. Open the driver in a `with` block, pass it in `tools`, and iterate over the runner. `example_browser_provider` and `ExampleBrowser` are made up, so substitute a real provider's package and class.

```python
from anthropic import Anthropic
from example_browser_provider import ExampleBrowser  # made-up provider

client = Anthropic()
with ExampleBrowser() as browser:
    runner = client.beta.messages.tool_runner(
        model="claude-opus-5-6",
        max_tokens=1024,
        tools=[browser],
        messages=[
            {"role": "user", "content": "Open example.com and tell me its heading."}
        ],
    )
    for message in runner:
        print(message)
```